**We prototyped Okta federation in the Claude Console wizard. Now we want to redo it through the Admin API, so do I need a different set of settings?**

No translation is needed. For Okta Workload Identity Federation (WIF), which exchanges an Okta JWT for a short-lived Claude API token, the federation issuer values and the federation rule values are identical in both places. The issuer URL and discovery mode that you typed into the wizard are what you send to the Admin API, and the same goes for the rule's match, target, workspace, OAuth scope and token lifetime.

Check access before you begin. Whoever does the setup needs permission to create service accounts, federation issuers and federation rules in the Claude Console for your Anthropic organization.